**I keep searching for something like a "credentials" permission so our rotation script can swap out what's stored in a vault. Where is it on Claude Models on Google Cloud (Anthropic managed)?**

Credential operations are authorized by the vault permissions in Google Cloud IAM:

| Credential operation | Permission | The permission also covers |
| --- | --- | --- |
| Create, change or delete | `vaults.update` | `POST /v1/vaults/{vault_id}` |
| Archive | `vaults.archive` | `POST /v1/vaults/{vault_id}/archive` |
| Read | `vaults.get` | `GET /v1/vaults/{vault_id}` |

Your script needs `vaults.update` to change a credential with `POST /v1/vaults/{vault_id}/credentials/{credential_id}`, which means `roles/claude.user` or `roles/claude.admin`. Notice the third column: the permission that edits credentials also updates the vault, and the one that archives a credential can archive the entire vault.